**Worked example: planning the last stretch of a Claude Academy course**

Priya has finished the first six subject modules of "Claude with Amazon Bedrock" on Claude Academy, ending with the quiz on features of Claude. She wants to know what remains, so she writes it out in order.

First comes the Model Context Protocol (MCP) module, with eleven lessons:

1. Introducing MCP
2. MCP clients
3. Project setup
4. Defining tools with MCP
5. The server inspector
6. Implementing a client
7. Defining resources
8. Accessing resources
9. Defining prompts
10. Prompts in the client
11. MCP review

After the review she takes the Quiz on Model Context Protocol. She sets aside about 6 minutes for it, the time the course lists, and notes that it is the seventh of the course's eight quizzes.

Next is the Agents module, with seven lessons:

1. Claude Code in action
2. Enhancements with MCP servers
3. Parallelizing Claude Code
4. Automated debugging
5. Computer Use
6. How Computer Use works
7. Qualities of agents

The Agents module has no quiz of its own. The final assessment quiz follows it as quiz 8 of 8. Priya therefore has eighteen lessons and two quizzes left, and the course offers a completion badge, listed after the final assessment.